The `linkedin-ads-experiments` skill comes with the LinkedIn Ads Optimizer – Automations.app plugin, which is listed in the Claude marketplace. It designs LinkedIn Ads tests, and those tests can address audience, offer, creative, Lead Gen Forms, bidding or measurement. The listing states that the test designs carry qualified-pipeline guardrails.